**Is streaming the only way to read one subagent's events in Claude Managed Agents? My nightly report job runs hours after the work happened.**

No, streaming is one of two options. Each subagent in a multiagent session has its own event stream, called a session thread, and Claude Managed Agents (beta) offers two reads on it:

```http
GET /v1/sessions/{session_id}/threads/{thread_id}/events
GET /v1/sessions/{session_id}/threads/{thread_id}/stream
```

The first, ListThreadEvents, returns the thread's past events as a paginated list, which suits a nightly job. The second, StreamThreadEvents, streams that thread over server-sent events (SSE). In Python and TypeScript they are `client.beta.sessions.threads.events.list` and `client.beta.sessions.threads.events.stream`. Both requests need `anthropic-beta: managed-agents-2026-04-01`, and the SDK supplies that header automatically.